`description` is a read-only String in the `items` of the `anthropic_beta_memory_stores` data source from the Anthropic Terraform provider. It is free text, up to 1,024 characters, saying what a memory store contains, and it is an empty string when unset. The text is included in the agent's system prompt when the store is attached, so it should be worded to be useful to the agent.

```hcl
data "anthropic_beta_memory_stores" "all" {}

output "descriptions" {
  value = data.anthropic_beta_memory_stores.all.items[*].description
}
```